Halfway through discussing a new checkout feature with Claude Code, a developer has to switch to the release branch to check an urgent bug. He hesitates: will the switch wipe the conversation, or will Claude keep reading the old branch's code?

Neither happens. In Claude Code, Claude sees the files of whichever git branch is currently checked out. After he switches, Claude sees the release branch's files, while the conversation history stays the same. He can change branches and keep talking in the same session, with no restart. One consequence follows from this: earlier messages still describe the feature branch, even though the files Claude now sees belong to the release branch. If he wants to work on both branches at once, git worktrees give each branch a separate directory with its own session.